**Three Viewing Situations and What a Chart Needs in Each**

People meet a chart in different ways. The data-visualization skill in Anthropic's Data Analyst plugin, which guides Claude in building Python charts and lives in the GitHub repository anthropics/knowledge-work-plugins, addresses several of them. The comparison below sets three side by side.

| Situation | What the skill calls for |
|---|---|
| A reader uses a screen reader | Alt text describing the key finding, a data table alternative alongside the chart, and semantic titles and labels |
| A reader is colorblind | Testing with a colorblind simulator, for example Coblis or Sim Daltonism |
| The chart is printed | Considering whether it still works in black and white |

A screen reader is software that reads content aloud, so its user depends on text. The skill's three measures all supply text. Alt text, a written description of the image, is meant to state the chart's key finding. The data table offers the values in a separate form next to the visualization. Semantic titles and labels name what each element represents.

The colorblind case differs because the skill names a kind of tool for checking the result. A colorblind simulator shows how a chart appears to viewers with color blindness. Coblis and Sim Daltonism are given as examples rather than as the only choices.

Printing belongs to the skill's general accessibility guidance, which includes two other requirements for any audience. There must be sufficient contrast between data elements and the background. Information should not be conveyed only through spatial position, and the fix the skill gives is to add labels.